Dev, a security lead at an organization under HIPAA, wrote deny rules in managed settings to stop deletions and reads of a certain path. He wants to know whether an employee's Claude Code plugin could run the same command the model is forbidden.

With the `hipaa-default` mod, `ceiling`, the value its rules check before refusing, is `deny` on a mod's or hook's call of any tool that a deny rule in managed settings covers. Rules with content count, such as:

```
Bash(rm *)
Read(path)
```

They are matched for the mod or hook just as they are for the model, and the call is refused unless the code is the organization's own.

Two things are not held: a shell form that Claude Code only asks the model's user about, and any other rule that a tool applies only while it runs.